**Q: Is there a plugin for Claude that helps with building apps that use maps and location data? I heard Mapbox has something.**

Yes. The Claude plugin marketplace on claude.com lists a plugin called Mapbox, and the listing names Mapbox itself as the maker. According to its description, the plugin provides two kinds of things: Mapbox skills and MCP (Model Context Protocol) servers. Both are aimed at one job, which the listing words as "building location-aware applications with AI." A location-aware application is one whose behavior depends on places, positions or maps. The marketplace page for the Mapbox plugin also has a link to view the plugin's source, so you can look through the skills and MCP servers before you install it.